Dana manages Windows desktops for a retail chain. She gave the buying team and the marketing team different Claude Desktop settings through per-user Group Policy. The values are in each user's registry, yet the app acts as though they don't exist. An earlier test left one blank value in the computer-wide policy key.

That leftover is enough. Claude Desktop on Windows doesn't merge the two policy hives: when machine policy is present, it ignores `HKCU\SOFTWARE\Policies\Claude` entirely. Machine policy counts as present if any `REG_SZ`, `REG_EXPAND_SZ`, or `REG_DWORD` value sits directly under `HKLM\SOFTWARE\Policies\Claude`. An empty string counts, and so does the key's unnamed default value when it is set. To vary settings per user group through user policy, Dana removes the blank value, checks that the default value is unset, and keeps `HKLM\SOFTWARE\Policies\Claude` empty.